Two recruiters at the same firm added the same Claude plugin. One says it splits her hiring tasks among specialist helpers. The other, working in an ordinary chat conversation, sees only part of that and suspects his install is broken.

The gap can come from where each of them works. A plugin can contain skills, commands, MCP connectors, and agents. Chat, Cowork, and Claude Code each load the components they support and skip the others, so one plugin can do more in Cowork than in a chat conversation. Agents, the specialists Claude delegates part of a task to, are an example: Cowork and Claude Code support them, while chat skips them except in a conversation with the unified Claude experience, which combines chat and Cowork. To get what his colleague gets, the second recruiter starts a Cowork task.